Who should be contacted when a team uses Claude Models on Google Cloud (Google managed) and has no Anthropic account team? The Anthropic sales team takes that inquiry, while a company that does have an account team goes to it directly. Neither contact is the route on Amazon Bedrock, where AWS provides access. These are the platform-specific paths to Enterprise Frontier Safeguards (EFS), which is in beta.